**Keeping server output and page rendering in step in the Chat SDK quickstart**

In the research analyst app at `managed-agents/chat-sdk` of anthropics/claude-quickstarts, built on Vercel's Chat SDK and Claude Managed Agents, the server writes cards and tool-call traces that the chat page then renders. Both sides rely on common formats for those cards and traces, and the definitions are kept in `src/brief.ts`. The "brief ready" card itself is written in JSX and has a fallback for the web; the two are found in `src/card.tsx`.